Through scheduled deployments, Claude Managed Agents runs an agent repeatedly on a cron schedule. Managed Agents is Anthropic's pre-built, configurable agent harness, which is in beta and runs in managed infrastructure. Scheduled execution is one of the workload needs it is best for, next to long-running execution and stateful sessions, and scheduled deployments are the feature that meets it.